`axScreenReader` is the Boolean setting that enables screen-reader mode in Claude Code. With `true`, output is rendered as flat text, free of decorative borders and animations. The key is unset by default, leaving the mode off. Because screen-reader mode relies on the classic renderer, the `tui` setting does nothing while the mode is active. One exception applies: background sessions that you attach to still render fullscreen.

```json
{
  "axScreenReader": true
}
```